**I'm new to this. Why would letting Claude "think" first improve an answer? Isn't it the same model either way?**

The difference comes from how a response gets written. Claude produces text a token at a time, a token being a word or a piece of one. With no thinking, the opening words already belong to the answer, so Claude has nowhere to try out an idea or notice an error beforehand.

The thinking feature on Claude Platform supplies that space. Ahead of the answer, Claude can restate the problem, try approaches, check the results, and abandon paths that fail. It then writes the reply from that work. Asked whether a 25% discount or a $15 coupon should come first on a $120 jacket, Claude can compute both orders before committing to one.